**The share link check in Remote Control**

The share link check is a safeguard in Claude Code Remote Control, the feature that connects a local session to claude.ai/code or the Claude app. It requires Claude Code v2.1.324 or later. When `/resume` or `/teleport` opens another conversation, Remote Control disconnects if the connected session has a share link, or if Claude Code can't check for one. Without the disconnect, people holding the link would see the newly opened conversation. To connect the new conversation, run this in your terminal:

```text
/remote-control
```